**Have a BAA. Blocked from Enterprise Frontier Safeguards on Google Cloud?**

*Heard a BAA rules it out. True for Claude Models on Google Cloud (Anthropic managed)?*

Having a Business Associate Agreement (BAA) with Anthropic doesn't, by itself, stop you from using Enterprise Frontier Safeguards (EFS, in beta) on Claude Models on Google Cloud (Anthropic managed). What you heard does hold elsewhere: a BAA excludes EFS on two other platforms.

The setting to check here is HIPAA readiness. Any organization that has it turned on is ineligible for EFS. HIPAA readiness requires a BAA, but the two aren't the same thing, so a BAA alone leaves EFS open on this platform. The BAA still doesn't cover EFS, so protected health information must stay out of EFS workspaces.